Claude Opus 4.7 supports higher-resolution images than the Claude 4.6 family does. Anthropic's computer and browser use guide of May 13, 2026 gives its API limits as a maximum long edge of 2576 pixels and a maximum of 3.75 megapixels in total. As with the 4.6 family, whose limits are 1568 pixels and 1.15 megapixels, an image that goes over either limit is downscaled internally before the model sees it.